Pulpit AI, which converts sermons into shareable content for pastors, saw a 200% increase in its customer base within three months of integrating Claude. The figure comes from Anthropic's case study on the company. That case study links the growth to lower costs: switching to Claude Sonnet cut costs by 80%, and it says this cost reduction fueled the rapid growth that followed.